**`ANTHROPIC_DEFAULT_HAIKU_MODEL` in commerce-agents**

`ANTHROPIC_DEFAULT_HAIKU_MODEL` names the model for the Claude Code CLI's small-model calls. The deployment guide of Anthropic's commerce-agents repository says to set it when a platform needs its own id for those calls. Like the other platform variables used by the Agent SDK runtimes, it belongs to Claude Code, and the Claude Code documentation is the reference for it.

```python
from shopping_agent_sdk import make_options

options, toolset = make_options()
options.env.update({"ANTHROPIC_DEFAULT_HAIKU_MODEL": "your-platform-model-id"})
```